A developer at a real estate brokerage is building a tool that turns neighborhood sales notes into slide decks for agents. Her prompt says only "make slides about this," and she has budgeted time for several rounds of cleanup on every deck.

Anthropic's prompting guidance for current Claude models, including Claude 4.6 and later models, says the latest models create presentations, animations and visual documents with strong instruction following. The output is usually usable on the first try. For the best results, the request should name the design qualities she wants. The recommended prompt is:

```text
Create a professional presentation on [topic]. Include thoughtful design elements,
visual hierarchy, and engaging animations where appropriate.
```

She replaces `[topic]` with the subject of each deck, such as spring home sales in a given neighborhood, and sends the agent's notes along with it.